The code of a small Rust program comes back in a `text` field, next to its `uri` and `mimeType`, inside the `contents` array of this Model Context Protocol (MCP) `result` object:

```json
{
  "resultType": "complete",
  "contents": [
    {
      "uri": "file:///project/src/main.rs",
      "mimeType": "text/x-rust",
      "text": "fn main() {\n    println!(\"Hello world!\");\n}"
    }
  ],
  "ttlMs": 60000,
  "cacheScope": "private"
}
```

Caching information travels in `ttlMs` and `cacheScope`, whose values here (60000 and `"private"`) are sample values. Version 2026-07-28 gives this object as its example response to `resources/read`.